A per-session clone credential authenticates git inside the `checkout` hook, the script that replaces the built-in clone on a Claude Code self-hosted runner (public beta, Team and Enterprise plans). Getting one takes two steps. First, verify `CLAUDE_CODE_SESSION_ACCESS_TOKEN` with a standard JWT library against the JWKS endpoint under `CLAUDE_RUNNER_API_BASE_URL`. Second, have your credential service issue a short-lived clone credential for the identity in the token's `act` claim. Key the credential on `act.sub`, and don't make `act.email` a requirement. Behind a self-hosted Agent Proxy, the verification step needs a runner that registers directly.